Designing a database table is the first task for a staffing firm's developer, who must store Claude Enterprise spend per claude.ai project and wants to know which fields will arrive.

In the Usage and Cost Analytics API, a cost report grouped by project and project tag (beta, header `analytics-usage-cost-2026-08-24`) returns rows in the response's `data` list. Each row has `starting_at` and `ending_at`. Its `group` object includes `claude_project_id` and `tags.claude_project.<tag key>`, which holds the project's label, for example `cost_code` = `CC-4410`. Its `cost` object has `currency`, `amount`, `list_amount` and `requests`.

Some usage has no project or no tag value, so Python code iterating over the result of `client.beta.organization.analytics.cost.list` should read the tag defensively:

```python
for row in rows:
    cost_code = (row.group.tags or {}).get("claude_project", {}).get("cost_code")
    print(f"{row.group.claude_project_id}, {cost_code}: {row.cost.amount}")
```